# Briefing: The OBF Token in a Zoom Meeting SDK Bot

**Role.** According to the Meeting SDK Bot (Linux) guide in the Zoom plugin (partner-built, anthropics/knowledge-work-plugins), a Meeting SDK bot is a visible participant that authenticates with a JWT plus an OBF token. The OBF token lets it join "on behalf of" a user, the owner. By contrast, an RTMS bot is an invisible read-only service that relies on a REST API trigger plus a webhook.

**Use at join time.** The guide's C++ example fetches the token and the meeting info from the REST API and aborts with exit code 1 if either is empty:

```cpp
string obfToken = fetchOBFTokenFromAPI(USER_ID);

if (meetingInfo.empty() || obfToken.empty()) {
    cerr << "ABORT: Failed to get meeting info or OBF token" << endl;
    return 1;
}
```

The token then goes to `joinMeetingWithRetry` together with the meeting number, password and bot display name. A failed join also ends the program with exit code 1.

**Owner presence.** Joining works only while the owner is in the meeting, which is why retry logic is required. RTMS bots depend on no participant, and retries do not apply to them because they are webhook-based. When all attempts fail with "owner not in meeting", the guide advises verifying that the token holder has joined, raising `join_retry_attempts` or `join_retry_interval_ms`, not joining before the start time, and considering a webhook for the owner's `meeting.participant_joined` event.

**Expiry.** A token that lapses mid-meeting makes reconnection fail with "invalid token". The bot should obtain a new one in its `attemptRejoin()` method before rejoining and watch `expire_in` in the API response. Longer-lived tokens can be requested, with a ceiling of 7200 seconds (2 hours).